**My review screen breaks on resolved requests. I thought the spend snapshot stayed attached afterward?**

It doesn't stay. In the Claude Enterprise Spend Limits API, `spend_summary` on a spend limit increase request is a live view meant for the decision: while the request is `pending`, it normally shows the member's current effective spend limit and period-to-date spend. Requests in `approved` or `denied` status carry `null` in that field.

Filtering the screen down to pending requests won't fully fix the crash. A pending request might also have a `null` `spend_summary` if the summary could not be computed. Check for `null` before reading the field, whatever the status is.